`client.Beta.Bedrock.Agents` (Go) and `client.beta().bedrock().agents()` (Java) reach the agents resource of Claude Managed Agents on Amazon Bedrock (beta), and both include a Bedrock level in the path. C# and PHP have no such level:

```
C#:  client.Beta.Agents
PHP: $client->beta->agents
```

These resources come with dedicated parameter types that show the fields of each request. For creating an agent the type is `BedrockAgentCreateParams`, which the Go SDK calls `anthropic.BetaBedrockAgentNewParams`.